# Four mistaken beliefs about adaptive thinking

Developers new to adaptive thinking in the Claude Messages API often bring assumptions that do not hold. The feature lets Claude choose, request by request, whether to reason and how far. A correct call in Python looks like this:

```python
import anthropic

client = anthropic.Anthropic()

response = client.messages.create(
    model="claude-opus-5-6",
    max_tokens=16000,
    thinking={"type": "adaptive"},
    messages=[{"role": "user", "content": "Why might adding one month to January 31 fail?"}],
)
```

**"I should add a token budget for the reasoning."** There is none to add. Adaptive thinking does not take `budget_tokens`. Code that still sets it needs the extended thinking migration steps.

**"Every model switches on and off the same way."** The Messages API enables adaptive thinking by default, yet some models have it off until `thinking` is set to `{"type": "adaptive"}`, as above. In the other direction, `thinking: {"type": "disabled"}` works solely on models that accept it.

**"Claude reasons first even when I force a tool."** It does not. With a call forced through `tool_choice`, the tool call comes first in the response and no thinking is present. Forced tool use is also rejected by some models.

**"A well-worded prompt is the best lever."** Effort, the level from `low` to `max` that sets how readily Claude thinks, should come first. Its levels are calibrated, while prompt results hinge on exact wording. When a phrase does nothing, make it more direct. A request for less thinking can hurt tasks that depend on reasoning, and on Claude Fable 5.2, Claude Sonnet 5.5 and Claude Haiku 5.5 a prompt does not reliably reduce thinking, so lower effort there.